Crossword constructors use a tool that brainstorms themes on Claude Fable 5.2, storing each reply along with its reasoning. The developer wonders two things: whether resending that reasoning hurts caching, and whether a stored session can continue on Claude Fable 5.1.

Resending is safe on the Claude API under two conditions. The receiving model must be able to read the thinking blocks, which hold Claude's earlier reasoning, and the app must pass them back unchanged. The prompt cache then stays intact, so the history should be replayed exactly as received.

Continuing on the older model is different. No model released earlier than Claude Fable 5.2 or Claude Mythos 5.2 can read their thinking blocks, so the API drops the blocks from a request to Claude Fable 5.1. The move is also a model switch, and caches are model-scoped, so nothing cached on Fable 5.2 carries over.